Claude Code Security scans codebases for security vulnerabilities and suggests targeted patches for human review. Anthropic's "The Founder's Playbook: Building an AI-Native Startup" presents it as going further than a first-pass review by Claude and says it surfaces issues that traditional methods often miss. At the time the Playbook was published, Claude Code Security was a limited beta release, so the guide tells founders to check its current availability before building it into their workflow.